**Which problems with fetching an inclusion proof make axt-verify report a real verification failure?**

Three of them produce exit status `1`. An inclusion proof is the evidence that an event sits at its index in the signed Access Transparency transparency log (beta), and `axt-verify` fails when:

1. The proof request is refused with `400`, `401`, or `403` for an event the Activity Feed served you.
2. The proof that comes back is for a `leaf_index` other than the one requested.
3. In `axt-verify events FILE`, the event's index was already covered by the latest checkpoint when the check began, yet no proof is served before the wait runs out.

Treat these as security findings rather than transient errors. Preserve the output and state file, and contact your Anthropic account representative or Anthropic support.